The session event stream that `events.stream(&session.id)` opens in the Rust SDK for Claude Managed Agents (beta) may close early. The `while let` loop over `stream.try_next()` can therefore exit, or the call can return an error, while the agent's turn is still underway. A finished stream proves nothing about the turn, so track the outcome from status events.

```rust
let mut finished = false;
while let Some(event) = stream.try_next().await? {
    match event {
        Event::SessionStatusIdle(idle) if idle.stop_reason.kind() != "requires_action" => {
            finished = true;
            break;
        }
        Event::SessionStatusTerminated(_) => {
            finished = true;
            break;
        }
        _ => {}
    }
}
```

If `finished` stays false, or the read fails, reconnect.